**`AskUserQuestion` tool input in Claude Code hooks**

`AskUserQuestion` is the Claude Code tool that puts one to four multiple-choice questions to the user. A `PreToolUse` hook, a handler that runs before a tool call, sees them in `tool_input.questions`. Each item in that array has a `question` string, a short `header`, an `options` array whose entries carry a `label` and a `description`, and an optional `multiSelect` flag.

```json
{
  "questions": [
    {
      "question": "Which framework?",
      "header": "Framework",
      "options": [
        {"label": "React", "description": "Component library"},
        {"label": "Vue", "description": "Progressive framework"}
      ],
      "multiSelect": false
    }
  ]
}
```